`"<plugin>" was not uninstalled:` begins the message Claude Code shows when it halts `claude plugin uninstall` or **Uninstall** in the `/plugin` **Installed** tab. When the message names a settings file, Claude Code removed the plugin's entry from `enabledPlugins`, read that scope's settings files back, and found either that the plugin was still switched on or that a file able to switch it on couldn't be read or checked. The plugin remains installed, and its saved options, secrets and data are kept, since deleting them while a settings entry could re-enable the plugin would lose them.